`closing-checklist.yaml` is the per-deal file kept by the closing-checklist skill in Anthropic's corporate-legal plugin (claude-for-legal repository). It lives at `~/.claude/plugins/config/claude-for-legal/corporate-legal/deals/[code]/closing-checklist.yaml`. The template opens with four deal-level fields, `deal_code`, `target_close`, `signing_date` and `last_updated`, followed by lists such as `conditions_precedent` (IDs like CP-001) and `closing_deliverables` (IDs like CD-001). A sample entry shows the eight fields every item carries:

```yaml
conditions_precedent:
  - id: CP-001
    item: "HSR waiting period expiration"
    category: "Regulatory"
    responsible: "Buyer counsel"
    due: 2026-04-15
    status: "Filed 2026-03-01, waiting period runs"
    blocking: true
    source: "Purchase Agreement §7.1(a)"
```